**Message streaming and streaming refusals**

Message streaming means receiving a Claude Messages API response incrementally, as server-sent events, while the response is being generated. Streaming refusals describe one way such a stream can end. When streaming classifiers stop the response for a possible policy violation, it ends with the `stop_reason` field set to `"refusal"`:

```json
"stop_reason": "refusal"
```

A client that reads streamed output can check this field to recognize the case.